**Inspecting console output and requests in browser use**

Debugging a webpage can call for its console messages or its request history, and the Claude API's browser use toolset (`browser_toolset_20260801`) has a member for each. A tab's log, warning and error lines come from `read_console`. The method, URL, status, MIME type and timing of its requests come from `read_network`. Your application's executor writes one line for each entry and includes only entries gathered since the previous read. Neither member is offered to Claude until it is enabled through the toolset's `configs` object.